**Which of five credential sources wins**

Five credential sources are checked in a fixed order, and the first one present is used. `ANTHROPIC_API_KEY` comes first and `ANTHROPIC_AUTH_TOKEN` second. Third is the profile that `ANTHROPIC_PROFILE` names, fourth is Workload Identity Federation, and last is the active profile stored by `ant auth login`. This standard chain applies when a client is constructed as `Anthropic()` without credential arguments, which is how the notebook in the knowledge-wiki quickstart of anthropics/claude-quickstarts builds its client.